**One model, two remedies: Java and Rust on `bedrock-runtime`**

Amazon Bedrock's `bedrock-runtime` endpoint carries Claude traffic over `InvokeModel` and `Converse` with AWS event-stream encoding. (The separate `bedrock-mantle` endpoint, Claude in Amazon Bedrock, uses the Messages API at `/anthropic/v1/messages` and SSE streaming.) Suppose a Java service and a Rust service both call Claude Opus 4.6 on `bedrock-runtime`.

They share a hazard. API version `2026-10-21` is what the latest Anthropic SDK sends by default, even via Bedrock, but models numbered 4.6 or lower don't support it there. A 400 error can result.

**Java uses an earlier SDK.** With the Anthropic Java packages held on major version 2, no header change is involved. The client takes a `BedrockBackend`, and the call uses a Bedrock model ID:

```java
import com.anthropic.bedrock.backends.BedrockBackend;

AnthropicClient client = AnthropicOkHttpClient.builder()
    .backend(BedrockBackend.fromEnv())
    .build();

Message response = client.messages().create(
    MessageCreateParams.builder()
        .model("global.anthropic.claude-opus-4-6-v1")
        .maxTokens(1024L)
        .addUserMessage("Name three sorting algorithms.")
        .build());
```

**Rust changes a header.** No release of the Anthropic Rust SDK predates `2026-10-21`, so there is nothing older to fall back to. The crate is added with its Bedrock feature, together with Tokio:

```bash
cargo add anthropic --features bedrock
cargo add tokio --features macros,rt-multi-thread
```

To reach Claude Opus 4.6, or any other model numbered 4.6 or lower, the Rust service sets the client's `anthropic-version` header to `bedrock-2023-05-31`.